**Pinning a coordinator means pinning its members too**

Pinning only the coordinator of a Claude Managed Agents multiagent setup to a geography leaves the configuration mixed, which is not allowed. The coordinator and the member agents on its roster must agree: one shared value everywhere, or no pin on any of them. A member left unset counts as a mismatch when the others are pinned. The value to align is `inference_geo`, found in each agent's `model` object and set to `"us"` or `"global"`.